Tax season is over, and a tax-preparation app will not need its filing agent's container setup until next year. A developer proposes shelving it now and bringing it back in January, the way one might with an old email thread.

That plan does not work in Claude Managed Agents. The setup is an environment, a reusable configuration template for containers, and it is archived with this call:

```
POST /v1/environments/{id}/archive
```

Archiving makes the environment read-only, and archived is a terminal state: there is no unarchive operation. Sessions that already use the environment continue, but new sessions cannot reference it. Come January, the team would have to create another environment with `POST /v1/environments` for its new sessions.

Since the app needs the same environment again, the developer should leave it unarchived over the off-season and keep archiving for environments that are finished for good.